**`CLAUDE_CODE_EVEN_MORE_DANGEROUSLY_SKIP_PERMISSIONS`**

`CLAUDE_CODE_EVEN_MORE_DANGEROUSLY_SKIP_PERMISSIONS=1` lets Claude Code run dangerous `rm` commands with no prompt in `bypassPermissions` mode. Doing so removes a safety prompt for destructive deletes, although there are cases where that prompt stays on. The variable requires Claude Code v2.1.311 or later. Set it in the environment that launches Claude Code, because Claude Code ignores it in the `env` block of a settings file.

```bash
export CLAUDE_CODE_EVEN_MORE_DANGEROUSLY_SKIP_PERMISSIONS=1
```